A candidate sitting a Claude certification exam is supervised by a proctor and has their identity verified. Anthropic describes the exams for its role-based certifications, which are open to members of the Claude Partner Network, as "proctored and identity-verified." The organization through which these exams are delivered is Pearson Professional Assessments, and people who pass receive a digital badge.